`notifications/resources/updated`, `ttlMs`, `cacheScope` and `lastModified` are the four Model Context Protocol (MCP) identifiers named in the change notification and caching item of the Filesystems Working Group charter. `ttlMs` is the time-to-live field, `cacheScope` is the cache scope field, and `lastModified` is an annotation. The group plans to specify how filesystem operations on MCP Resources interact with each of these and with the `notifications/resources/updated` notification.